The rate limit on Get Plugin Version, the Plugins API endpoint that returns one version of a Plugin for Claude Enterprise organizations, is 300 requests per minute. It is counted for the organization in which the key was created. If the key has no organization of its own, the count applies to the parent organization. The allowance is not reserved for this endpoint: all Plugins API `GET` requests and validation requests share it.